Training for her first marathon, an accountant remembers that a doctor once wrote something about her iron levels, but not when or in which note. She also wants to see whether her last blood work had anything outside the normal range.

The Flexpa connector for Claude handles both requests after she authorizes access to her record. For results, she can ask about her lab panels and individual observations, which come with reference ranges and abnormal flags. For documents, she can ask about her clinical notes and other documents, and Flexpa offers full text search across her whole record, so she can search for a word like "iron" without knowing which visit produced the note. Flexpa's listing in the Claude marketplace adds a limit: the connector is for reviewing her own records, is not a clinical decision-making tool and does not provide medical advice.